**Our servers restart nightly, mid-conversation. We only persist Claude's replies and regenerate the rest. Good enough?**

No. Persist both directions: what you sent to the Claude API and what came back. On models with preserved thinking, such as Claude Opus 5.6 and Claude Sonnet 5.6, changing the system prompt, the tools, or an earlier message can invalidate the thinking after it. The request then fails the prefix check and can get a 400 error.

After the restart, continue with an ordinary next request. Its `system`, its `tools`, and its earlier `messages` must hold the values they held before. Regenerating them is risky because any difference counts as a change, so save them, including context that your code added to a message, and replay the stored copies exactly.